Selecting `delete:compliance_user_data` when you create a Compliance Access Key gives that key the power to delete four kinds of content through Claude's Compliance API: user chats, files, projects, and code artifacts. The deletion is permanent. Leave the scope off when the integration does not delete anything. An eDiscovery tool that reads chats and files in a Claude Enterprise organization but never removes them is an example of an integration with no need for it.